An analyst comparing Claude configurations for a product-review classifier must summarize the results for her team. She has costs from the eval harness but has not verified that its accounting matches API billing, and she is unsure which numbers are safe to present.

Ratios are the sturdier choice. When comparing cells (each a Claude model at one effort level), a ratio between two cells measured on the same billing basis is more robust than either absolute cost. In one measured migration, the winner read 43% cheaper than the old-model baseline on the harness's token ledger. With both arms re-priced the way the API bills cached tokens, the reduction was about 40%, and the comparison was like-for-like either way.

She should lead with relative costs, confirm that both cells in each ratio share one basis, and name that basis.